Because the beta surface moves, guessing field names is ruled out when Claude helps someone set up or debug the assistant-ui × Claude Managed Agents quickstart. Every SDK call under `app/api/` and every field under `agents/` and `environments/` is to be checked against the `/claude-api` skill, invoked before anything else. After that comes `./skill.md`: Claude takes the user through its Setup checklist one step at a time and consults its Gotchas and debugging table for problems. These instructions are in the quickstart's CLAUDE.md, in the `managed-agents/assistant-ui` folder of anthropics/claude-quickstarts.